**Timeline: A Supplier Escape Through Chain 5 of Claude for Manufacturing**

The Claude for Manufacturing plugin links its skills into chains. Chain 5, supplier escape to alternate source, measures three moments in order, and the `root-cause-capa` skill is its step 2.

**1. Escape detected.** The chain's first segment begins here, and the skill's investigation time sits inside that segment.

**Between moments 1 and 2: the investigation.** The skill builds ranked candidate causes. Evidence about purchased material depends on the ERP, either NetSuite or Infor M3. When the ERP is unavailable, there is no lot or material-receipt evidence, and a supplier-caused determination usually cannot be reached. The skill tells Claude to report this limit and not to make the determination on weaker grounds.

**2. Supplier-caused determination.** Where the leading candidate points at purchased material, the skill emits the supplier-caused flag. It stamps this middle timestamp, `determination_made_at`, at the moment the flag is raised for approval. The skill notes that the stamp is easy to omit and impossible to reconstruct afterwards. Without it, investigation time and the sourcing handoff collapse into one undifferentiated number.

**3. RFQ issued.** The RFQ is the request for quotation that ends the measured sequence. The flag is what triggers the `supplier-quote-request` skill, which blocks on any flag that is not approved.

The same skill holds a second position in the plugin. It is also step 2 of Chain 2, inspection to CAPA (corrective and preventive action), where it follows `ncr-writeup`. Chain 2 closes on the 8D corrective action report and its redacted customer pack.